A consultant moves an agent that relies on skills into a memory-enabled sandbox and notices a failed download in the worker's log, after which the agent carries on without its skills. This is the stated trade-off of the docker-memory demo in Anthropic's claude-quickstarts repository.

The skills API takes the environment key and not the session token. In this demo a container holds only its session's token, and the environment key never enters it, so an agent with skills runs without them. The worker logs the failed download and continues.

She has two ways to get skills back. She can pass the environment key into the container as the `docker/` demo does and accept its weaker isolation, or she can bake the skill files into the image.